**Reading a `scroll` call**

The `scroll` member of the `computer_toolset_20260801` toolset reaches your application as a `tool_use` block from Claude. Its `name` is `scroll` and its `toolset_name` is `computer`. The input says which way to scroll (`scroll_direction`), how many wheel clicks to apply (`scroll_amount`) and, optionally, at what position in screenshot pixels (`coordinate`). This block asks for three clicks downward at 500, 400:

```json
{
  "type": "tool_use",
  "id": "toolu_01Yc5h8UmZ2xNv4qA7bP9fRd",
  "name": "scroll",
  "toolset_name": "computer",
  "input": {
    "coordinate": [500, 400],
    "scroll_direction": "down",
    "scroll_amount": 3
  }
}
```